**New to this: what counts as useful "timing logs" for a Claude API app? We log plenty, but I can't tell which lines matter.**

Look for two things on every call: its timestamps and its `usage` object. Then roll those records up per task, meaning the whole job your user is waiting on, which may span several model calls. If answering one support ticket takes six Claude API calls, group all six together, so that you see the time per completed ticket and not six unrelated numbers. These logs come from traffic your application has already sent, so using them for latency profiling is unbilled. That makes them the cheapest source of evidence and the first one to check.